**Branching on `tool_name` in `can_use_tool` (Claude Agent SDK, Python)**

The `can_use_tool` callback in the Claude Agent SDK gets the tool name as its first argument. Comparing it with `"AskUserQuestion"` separates Claude's clarifying questions from ordinary tool approval requests:

```python
async def can_use_tool(tool_name: str, input_data: dict, context):
    if tool_name == "AskUserQuestion":
        return await handle_clarifying_questions(input_data)
    return await prompt_for_approval(tool_name, input_data)
```

Both `handle_clarifying_questions` and `prompt_for_approval` are functions that you write yourself. In TypeScript, the matching test inside `canUseTool` is `toolName === "AskUserQuestion"`.